Amara coordinates volunteers for a food bank and sits in on planning calls with several committees. On Friday afternoon she has a nagging sense that she promised things in at least three of them and can only name one.

The TwinMind connector for Claude covers this case. TwinMind is an AI meeting memory app that captures and transcribes meetings, and with its connector Claude can retrieve tasks and action items from them. The retrieval isn't limited to a single call. Claude can surface what was assigned to Amara across all of her meetings, so she can ask Claude what tasks she was given and get the items gathered from the different committee calls together, without rereading each meeting's notes one by one.